A secondhand bookstore's PHP site shows "listing complete" or "listing failed" based on a single value read at the end of each turn. The developer is about to let the agent keep working during slow price lookups and asks whether that one value is still enough.

For a Claude Managed Agents (beta) session with async tools, it isn't. A client that detects a refusal or a failed turn from `stop_reason` needs two more inputs: `stop_details` on idle events, and `session.error` events. In PHP and Java the two fields are `stopReason` and `stopDetails`, and in C# and Go they are `StopReason` and `StopDetails`. The agent can also stop while the short scripts that it wrote stay open, and those scripts can keep the session `running`. The site should read all three places before it picks a label.